Once a quarter, an engineering manager named Dana asks her team in chat which add-ons they have put into Claude Code, and the answers are always incomplete. She would like a running record of each addition, including whether it came from Anthropic's own catalog.

Claude Code calls these add-ons plugins and the catalogs marketplaces. Its OpenTelemetry export logs `claude_code.plugin_installed` at the moment a plugin finishes installing, for example from the `/plugin` command. Two attributes answer Dana's questions. `marketplace.is_official` is `"true"` when the plugin came from an official Anthropic marketplace and `"false"` for any other. `install.trigger` is either `"cli"` or `"ui"`.

Events travel over the logs exporter, so the setup looks like this:

```bash
export CLAUDE_CODE_ENABLE_TELEMETRY=1
export OTEL_LOGS_EXPORTER=otlp
export OTEL_EXPORTER_OTLP_PROTOCOL=grpc
export OTEL_EXPORTER_OTLP_ENDPOINT=http://localhost:4317
```

Filtering for `marketplace.is_official` equal to `"false"` lists the installs from outside Anthropic's marketplaces.